**Modeling a Managed Agents session as a state machine**

Client code that models a Claude Managed Agents session as a state machine needs four states. Active work by the agent is entered on `session.status_running`. A stop to wait for input is entered on `session.status_idle`. The wait for the orchestration system to pick the session up after a retryable error is entered on `session.status_rescheduled`. The final state, in which the session can never be used again, follows either completion or an error and is entered on `session.status_terminated`.